A host can be permitted for the agent and still be out of reach in Claude Desktop on third-party (3P), because two separate boundaries apply. The corporate perimeter firewall decides what the device can connect to, and it can block a destination regardless of the app's settings. Independently of that, the reach of the agent's web-fetch and shell tools is governed by the agent egress allowlist, which admins define with the `allowedEgressHosts` key.